**Shipping a Claude-powered iOS app without a server**

*I've always heard you must run a proxy to keep an API key out of a mobile app. Is that true for Claude on Apple platforms?*

A proxy is one option, but App Attest authentication in the beta Claude for Foundation Models Swift package removes the need for it:

```swift
ClaudeLanguageModel(
  name: .sonnet5,
  auth: .appAttest(clientID: "clid_...")
)
```

Every installation uses Apple's App Attest service to prove it is a genuine, unmodified build of the app you registered. Anthropic responds by giving the device a short-lived access token, with usage billed to your workspace. No API key goes into the app, and you operate no proxy. The client ID comes from registering the app in the Claude Console. A physical device is required.